At a medical billing company, developers want coding help in their terminals and operations analysts want to work in Cowork, and both groups touch patient claims and want Claude Fable 5. One setup serves them all: a HIPAA-ready Claude Enterprise plan with the HIPAA configuration applied to both Claude Code (local mode) and Cowork (local mode). With a signed Business Associate Agreement (BAA) and that configuration, three surfaces are Eligible Services, meaning covered under Anthropic's BAA: Claude Code in the terminal, Claude Code in the Code tab of Claude Desktop, and Cowork in Claude Desktop. Anthropic keeps requests from both products under standard retention, so members can use Covered Models, the models like Claude Fable 5 that require 30-day data retention. The configuration has to be applied to both products, not only to the one that a given team uses.